Who uses what the account powers? That test settles the purpose you report when Anthropic's Verification Portal asks what an AWS account or Google Cloud project is for. If only you or your team rely on it for assistants, coding help, or data analysis, pick **Internal use**. If outsiders use the product or service, pick **Customer use**, including when it's free and when those end users can't send prompts to the model.